The server-chart `helm upgrade` starts the old server on Kubernetes during a database restore of self-hosted Claude Managed Agents:

```bash
helm upgrade cma-server kubernetes/server/chart --namespace cma-server -f cma-server-values.yaml --wait
```

It has two known traps. If the deployment uses autoscaling, this usual upgrade does not start servers that were stopped, and you follow the two steps for autoscaled servers to bring them up. If the command reports failure even though the servers are ready, check the environment key of the dispatcher, the component that manages sandboxes. That key might be newer than the backup.